`?event={event_id}` is a suffix for session URLs in the Claude Console. Append it to the URL of a Claude Managed Agents (beta) session, with `{event_id}` replaced by the ID of the event you care about, and the session opens at that specific event. The page that opens is the session viewer, which is accessible only to Developers and Admins.

```
?event={event_id}
```